# Worked example: a coordinator agent on Amazon Bedrock, request and response

A team creates a coordinator with Managed Agents on Amazon Bedrock (beta). A coordinator's primary thread spawns session threads that run agents from its roster. This excerpt of the `POST /anthropic/v1/agents` body omits the required `name`, `model` and `execution_identity`, and also the built-in toolset entry:

```json
{
  "tools": [{"type": "memory_toolset_20261030"}],
  "multiagent": {
    "type": "coordinator",
    "agents": ["agent_01AbCdEfGhJkMnPqRsTuVwXy"]
  },
  "skills": [{
    "type": "s3_mount",
    "mount_path": "/mnt/skills",
    "region": "us-east-1",
    "s3_uri": "s3://example-bucket/skills/{session_id}"
  }]
}
```

The memory entry has only a `type`, so the agent gets every memory tool under `always_allow` for reading and writing the memory stores attached to its session. The `s3_mount` skill requires that S3 folders and files are turned on for the account (otherwise the request fails with a 400 error) and that the agent has the `read` tool enabled.

Three parts of the response deserve attention.

**The roster.** The bare ID string is resolved to a specific version. If that agent's most recent version is 3, the entry reads `{"type": "agent", "id": "agent_01AbCdEfGhJkMnPqRsTuVwXy", "version": 3}`. An agent that is single-threaded returns null for `multiagent`.

**The skill folder.** `s3_uri` becomes `s3://example-bucket/skills/{session_id}/`, with exactly one trailing slash. The variable `{session_id}` remains literal in the agent object, because the service replaces it with each session's own ID when that session is created.

**The agent's ARN.** `resource_arn` identifies the new agent and should not be confused with the IAM role in `execution_identity`. Its value is permanent, and only an agent created without one has null there.